**Restarting a background job that never got going**

Kofi, a technical writer, moved a docs cleanup to the background in Claude Code, where sessions run without an interactive terminal of their own. It stopped before its first response finished. Attaching now gives him `This session has no saved transcript`, and he wants to get the stopped session going again.

Claude Code offers two ways to start it fresh. The first is the respawn command, using the ID that appears in the error message:

```text
claude respawn <id>
```

The second is in agent view, where background sessions appear as rows: press `Enter` twice on the session's row.

Either route is a fresh start. The session was moved to the background with `←` or `/background`, ran no turn of its own, and Claude Code couldn't find the conversation it came from, so nothing exists to resume.